Only some of the rules written on a PHP structured output class travel to the Claude API as part of the JSON schema. With the Anthropic PHP SDK's `#[Constrained]` attribute, the ones that do are `description`, `format`, `const`, `itemClass` and `minItems` (when it is 0 or 1). This group is called the API-enforced constraints. Both arguments in this declaration belong to it, so both are sent in the schema:

```php
#[Constrained(itemClass: Address::class, minItems: 1)]
public array $addresses;
```